An architect named Priyanka uses Claude Code to organize project files, and she has loaded several bulky attachments into one conversation. Her next message fails, and she suspects the office Wi-Fi.

The cause is size. Claude Code calls the Claude API for model responses, and the Claude API has a 32MB request limit. When a request is oversized, Claude Code reports it with one of these messages:

```
Request too large for the API's 32MB request limit
Request too large
```

Claude Code classes both as request errors rather than network errors, so the thing to examine is the request being sent. The longer wording gives Priyanka the exact ceiling of 32MB. The same messages apply in the Claude Code CLI, the Desktop app and cloud sessions, which all wrap the same CLI.